**`CLAUDE_HELPER_CONTEXT`**

`CLAUDE_HELPER_CONTEXT` is an environment variable that Claude Desktop on 3P sets on every run of the credential helper, the executable that prints the inference token. The script uses it to judge whether interactive authentication, such as opening a browser or prompting for a device code, is appropriate. Its values are:

- `interactive`: the user started a session and is present, so interactive sign-in is acceptable.
- `mid-session-refresh`: a running session's credential expired; prefer a silent refresh.
- `scheduled-task`: a scheduled task started with no user present.
- `setup-test`: the connection test in the in-app configuration window.
- `background`: a background probe or health check.